**Q: `server_tool_results.except.tools` in `anthropic_beta_agents`: an empty list means nothing is excluded, right?**

No, an empty list is rejected. In the `anthropic_beta_agents` data source of the Anthropic Terraform provider, the variant that leaves out no tool's results is "all". The attribute in question sits at this path:

```
items.tools.agent_toolset_20260401.configs.web_fetch.url_sources.server_tool_results.except.tools
```

It lists the tools whose results do not contribute URLs that `web_fetch` may fetch. The parent block, `server_tool_results`, covers results from the `web_search` and `web_fetch` tools. An `except` list holds between 1 and 128 entries, and each entry must have a different name, so a tool cannot appear twice. The attribute is read-only in this data source.